**When the gateway can be shut down after moving Claude Desktop**

Changing the Claude Desktop configuration to Claude Enterprise is not the signal to retire existing infrastructure. As long as one user still has to migrate from the cloud provider setup, or one computer still runs Claude Code through the gateway, it needs to remain up. Claude Code is taken off it by a change to Claude Code's managed settings. Only after all users are migrated and no computer's Claude Code depends on it can an organization stop its Claude apps gateway.